**`disableNonessentialServices` and `sshTransport` in Claude Desktop v2.37337.1**

`disableNonessentialServices` stopped turning off Chart.js, Grid.js and Mermaid in artifacts as of Claude Desktop v2.37337.1 (2026-10-13); those three libraries began to come with the app. The same release changed `sshTransport`, a beta managed configuration key, so that a value that cannot be read counted as `builtin`.